**Letting Claude Code traffic pass through an LLM gateway under a provider restriction**

An organization that sends Claude Code requests through an LLM gateway or proxy, and that also restricts providers on its managed machines, has to allow the gateway explicitly. Doing so takes two entries in one managed source. The gateway's URL goes in that source's managed `env` block, and the provider list `allowedProviders` gains the entry `"customEndpoint"`. The `allowedProviders` setting itself is available from Claude Code v2.1.285 onward.